**The `icd10-cm` skill**

`icd10-cm` is one of the skills bundled in Anthropic's Claude for Healthcare plugin, intended for payers and providers. It takes clinical notes and turns them into claim-ready ICD-10-CM diagnosis codes. The work goes through the ICD-10 connector; the plugin connects a hosted MCP server called ICD-10 Codes that needs no setup. The skill shares the plugin's experimental status and has not been validated for clinical use.